**The php-lsp plugin and what it gives Claude Code**

Anthropic keeps its own plugins for Claude in the GitHub repository `claude-plugins-official`, which also holds the marketplace of the same name for Claude Code. The repository's `/plugins` directory contains the internal plugins that Anthropic develops and maintains, and php-lsp is one of them, in the folder `plugins/php-lsp`. Its purpose is to bring Intelephense, a PHP language server, to Claude Code, which gains code intelligence and diagnostics as a result.

A language server is a program that analyzes code written in one language and answers questions about it for other tools. Through Intelephense, Claude Code can use four features:

- **Go-to-definition** leads from a use of a name to the place where that name is defined.
- **Find references** works in the opposite direction and locates the places where a name is used.
- **Hover information** supplies details about a particular element of the code.
- **Diagnostics** are reports of problems found in the code.

These features depend on two conditions that must hold together. The php-lsp plugin has to be enabled, and `intelephense` has to be on the user's `PATH`, the set of directories searched when a command is run by name.

The plugin's scope is defined by file extension. It lists a single supported extension, `.php`, and the four features apply to PHP files.